**Pattern: resetting a plugin to marketplace-level control with the Python SDK**

Suppose an organization-owned plugin in a Claude Enterprise organization has collected two overrides: one group setting and its own organization-wide setting. The goal is for the marketplace default alone to apply. The Plugins API removes one target per request, so the reset takes two calls with an Enterprise Admin API key holding `write:plugins`.

```python
import anthropic

client = anthropic.Anthropic()
plugin_id = "plugin_01Hq3vX8kZcN2mB7pR4tY9wL"

for target in ["rbac_group_01F3xQqQzXyWvUtSrQpOnMlK", "organization"]:
    removed = client.organization.plugins.installation_settings.remove(
        target,
        plugin_id=plugin_id,
    )
    print(f"removed {target} from {removed.plugin_id}")
```

The target is the first, positional argument of `remove`, and the plugin goes in the `plugin_id` keyword.

The first iteration drops the group's setting. Members of that group then receive the organization-wide value, or the setting of another group they belong to.

The second iteration drops the plugin's organization-wide setting. `organization_installation_preference_inherited` turns `true`, and the plugin follows its marketplace's default now and after future changes. This call never clears group settings, which is why each group needs its own request.

Each success returns a `plugin_installation_setting_deleted` object. It has no `id`; `plugin_id` and `target` identify what was removed, and the second call's `target` is `{"type": "organization"}`. To confirm the work later, consult the Activity Feed, since the plugin's `updated_at` stays the same.

Running the loop twice does not succeed twice. A group with no setting left returns `404`, and so does the `organization` target of a plugin that already inherits.